**Test plan for a Plugins API client: edge-case responses**

These cases cover a client of the Claude Enterprise Plugins API, which uses an Enterprise Admin API key and is unavailable to Claude Console organizations and to organizations with HIPAA readiness enabled. An installation setting controls who can use an organization-owned plugin. A share is access granted by the owner of a member-owned plugin.

| # | Request | Expected result |
| --- | --- | --- |
| 1 | Remove a group's installation setting that exists | `type` is `plugin_installation_setting_deleted`, and `target` is `{"type": "rbac_group", "rbac_group_id": "rbac_group_..."}` |
| 2 | Remove a plugin's own `organization` setting | Same `type`, and `target` is `{"type": "organization"}` |
| 3 | Remove a setting for a group that holds none | `404` |
| 4 | Remove the `organization` setting of a plugin already inheriting its marketplace's default | `404` |
| 5 | List shares of a member-owned plugin that its owner never shared | Empty list |
| 6 | List shares of an organization-owned plugin | `404` |
| 7 | Send a `marketplace_id` without the `marketplace_` prefix | `400` |
| 8 | Send a prefixed `marketplace_id` that does not resolve | `404` |
| 9 | Send another organization's `marketplace_id` | `404` |

Cases 1 and 2 should also assert that the parser does not require an `id`. The deletion response carries `plugin_id` and `target`, the composite key, in its place.

Case 5 needs a companion fixture: a page whose `data` is empty and whose `next_page` is not `null`. The client must keep fetching, because an empty page represents the whole list only when `next_page` is `null`.

Cases 8 and 9 return the same status code, so an error message built from the status alone should name both possibilities. Case 7 is different: the ID itself is malformed.